`SELF_HOSTED_AGENT_PROXY_EXTRA_ALLOWED_ORG_IDS` lists other Anthropic organizations whose API keys programs in sessions can use behind Claude Code's self-hosted Agent Proxy. The value is a comma-separated set of full organization IDs (UUIDs), and there is no default. Set it on every copy of the proxy, then restart. List only organizations you control: every session behind the proxy can send data to a listed organization.

```bash
export SELF_HOSTED_AGENT_PROXY_EXTRA_ALLOWED_ORG_IDS="<org-uuid-1>,<org-uuid-2>"
```